To learn a prospect's pain, context and fit, the prep work is to find the signals that led to the meeting, prepare open-ended questions linked to them, and arrive with a hypothesis about the prospect's primary use case. That hypothesis comes from activity data and the persona from Spark, a source of research used by the Common Room plugin. The partner-built plugin's call-prep skill assigns this goal and these steps to the Discovery call in its call-types guide.